**GitHub MCP server and pull request work**

The GitHub MCP server, declared in an agent's `mcp_servers` list, lets a Claude Managed Agents (beta) agent create branches, commit changes and push them. The developer starts that work by sending the session a `user.message` event written in natural language, as in this Python call:

```python
client.beta.sessions.events.send(
    session.id,
    events=[
        {
            "type": "user.message",
            "content": [
                {
                    "type": "text",
                    "text": "Fix the type error in src/utils.ts, commit it to a new branch, and push it.",
                },
            ],
        },
    ],
)
```